Steno, a legal support services company, had explored AI solutions before it built Transcript Genius, its transcript analysis platform. At first, legal transcripts were too long for the large language models (LLMs) then available. That changed when Claude's 200K context window hit the market, at which point the Steno team knew it had the tools to realize its product vision. Steno chose Claude 3 Opus to drive the platform.